**Q: New to this. What's `custom_id` for in a Claude Message Batch, and can I just put the same label on everything?**

No, every request in a batch needs its own unique `custom_id`. It is the identifier you attach to each request so that you can match a result to the request that produced it. The Message Batches API doesn't guarantee result order, so position in the output tells you nothing reliable.

Choose values that mean something in your data. In Python:

```python
from anthropic.types.message_create_params import MessageCreateParamsNonStreaming
from anthropic.types.messages.batch_create_params import Request

request = Request(
    custom_id="product-4821-description",
    params=MessageCreateParamsNonStreaming(
        model="claude-opus-5-6",
        max_tokens=1024,
        messages=[{"role": "user", "content": "Describe a steel water bottle."}],
    ),
)
```

When results arrive, look each one up by its `custom_id`.